**Working on a lease without printing it**

Rosa manages a few rental flats and has a lease saved as a PDF. She wants to look through it on screen with Claude, add notes, and put her signature on it, without printing and scanning anything.

PDF Viewer is a plugin made for that kind of work. It is listed on the Claude marketplace at claude.com/marketplace/plugins/pdf-viewer, and it lets users view, annotate, and sign PDFs in a live interactive viewer. Those three verbs match Rosa's three needs: reading the lease, marking it up, and signing it.

To get it, she visits the listing and selects "Add to Claude", which opens in a new tab. The plugin's `/open` command then shows the lease in the viewer, `/annotate` handles the markup, and `/sign` places a signature or initials image on the document.